A yacht-charter company is moving its agent server to new infrastructure. The plan on the whiteboard has two steps, dump the database and load it on the other side, and says nothing of the deck plans and brochures that staff uploaded.

Those uploads would be left behind. On a self-hosted Claude Managed Agents server, the Files API (in preview) puts each file's contents in the file store, a bucket or, for servers on one host, a directory. A database backup doesn't include the contents, so a dump preserves none of the deck plans. The server doesn't encrypt them either.

Both jobs fall to whoever operates the deployment: back up the store and encrypt it yourself. For the move, the company adds a backup of the store beside the database dump. It also keeps store access to a single deployment, because a server running on a database copy can delete the files.